**Q: During express admin setup, how does Claude know where to send the issuer URL? And should I return a refresh token as usual?**

Your token response tells it, through one extra field named `ema_setup_endpoint`. Return no refresh token. The field's value must be an `https` URL on the same origin as your issuer, token endpoint, or MCP server:

```json
{
  "access_token": "setup-access-token",
  "token_type": "Bearer",
  "expires_in": 300,
  "scope": "ema_issuer:manage",
  "ema_setup_endpoint": "https://auth.example.com/ema/trusted-issuer"
}
```

Express admin setup belongs to Enterprise Managed Auth for Claude connectors, available on Team and Enterprise plans. It lets a customer's administrator register a trusted issuer with your authorization server from Claude.